One Anthropic model has the same specifications and the same pricing as Claude Fable 5 yet cannot be used by just any organization. It is offered separately, its purpose is defensive cybersecurity workflows, and an organization must first be verified through one of Anthropic's verification programs, such as the Cyber Verification Program. That model is Claude Mythos 5. An organization without such verification does not have access to it.